**Suppose one agent in my workflow run finds its slice of the codebase is huge. Will it fan out into a sub-run by itself?**

It can't. In Claude Managed Agents (beta), a workflow run is the execution of a program that runs many agents, each working in a session thread that the server creates. Runs are started only by the agent on the session's primary thread. An agent working in one of a run's threads can't start a run of its own, so runs never nest.

If that slice needs its own run, the agent on the primary thread has to start it. The new run counts toward the session's limit on runs open at once, which is 10 by default.